An Owner of a newly created Claude Team or Enterprise organization may find Slack, Gmail, Google Calendar and Google Drive enabled as connectors before anyone has added them. That is the starting state for many new organizations, though not for HIPAA-ready or K-12 education ones, which begin without them. Being enabled doesn't automatically give members access, as each person still authenticates. To review the enabled set or take a connector out, go to Organization settings > Connectors.